Joining a meeting as an attendee and starting it as host are different actions in the Zoom Meeting SDK, and the signature has to reflect which one is happening. Starting as host calls for the value `1`, and joining as an attendee calls for `0`. The field holding that number is `role`, and the Zoom plugin's Meeting SDK Signature Playbook says it "must match what you are doing."